The `predefined_agents` list under `subagents` holds up to 20 unique agents on a Claude Managed Agents coordinator (beta, type `multiagent_20261001`). That number counts the distinct agents listed and says nothing about how many instances are running. The coordinator, the agent that delegates, may spawn multiple copies of each listed agent. Spawned work falls under a separate limit: a session has at most 25 child threads, and idle threads count toward it.